**Q: Our team lives in Slack all day. Is there a way to get Claude in there so we can give it things to do without switching apps?**

Yes. The product for that is Claude Tag, which brings Claude into your team's Slack workspace. Once it is there, you and your teammates hand it work by tagging Claude in Slack, so the request starts in the place where your team already talks. If you are deciding where to begin, Claude Academy has a 3-minute tutorial called "Getting started with Claude Tag," and claude.com has the guides "Set up Claude Tag" and "Hand Claude Tag your first task."